AWS CLI credentials and an installed copy of SAM CLI are the two things a developer must have in place before working on AWS serverless applications with Claude through one marketplace plugin. The listing states both as requirements even though CDK is the plugin's default. The plugin in question is AWS Serverless, from the Claude plugin marketplace.